A developer is porting a language-practice app from the Claude API to Microsoft Foundry (hosted on Anthropic). Her existing Messages API requests to Claude Fable 5.2 include `speed: "fast"` so that practice dialogues come out quickly, and she plans to copy those requests unchanged.

They need an edit. That parameter turns on fast mode, the faster inference configuration with up to 2.5x higher output tokens per second, but Microsoft Foundry selects it another way. There, fast mode has its own model IDs ending in `-fast`, and the deployment sets the speed. For Claude Fable 5.2 the fast mode model ID is `claude-fable-5-2-fast`.

She sends her requests to a deployment of that model and leaves `speed` out of the request. To fall back to standard speed after a rate limit error, she retries on a deployment of the standard model.